**Questions and answers: using Claude on Claude.ai to get a feel for a formula**

*What can Claude build in the chat?*
Claude can create an interactive blank canvas inside a Claude.ai conversation. For linear regression, that can be a scatter plot with nothing on it yet. You click to add points, drag any of them, and the fitted line moves in response.

*Who is this for?*
It fits a learner who gets the right answer from a formula but cannot say ahead of time how the answer will shift when a value changes. Regression and probability are two examples, and the approach extends to anything where you can compute the result but not predict its movement.

*Does it interrupt studying?*
It is quick enough to do mid-study. When the idea clicks, you move on.

*Do I have to prepare a dataset?*
No. There is nothing to upload and no file to attach. You describe the gap in your understanding, and the prompt's wording does the work.

*How can I tell whether my intuition has improved?*
Have Claude turn the canvas into a prediction test. Claude generates test scatters, you say what you expect before touching anything, and Claude reports whether your instinct was right. A request such as this one works:

```text
Give me a few test patterns — show me a scatter and ask me to predict what one outlier will do before I drag it.
```